Schemas with many optional or union-type parameters have more room on Claude Opus 5.6, where the limits on those two kinds of parameter don't apply. The number of strict tools allowed in one request is also higher, at 256 compared with 20 on Claude 5.5 and earlier models. The other JSON Schema limitations for structured outputs and strict tool use still hold. What has been raised is the set of caps known as the complexity limits.